`federation_rule_id` is the path parameter of the Claude API's beta Get Federation Rule endpoint. It is a string holding the ID of the federation rule to retrieve, and federation rule IDs begin with the prefix `fdrl_`. With the example ID in place, the route reads:

```
GET /v1/organizations/federation_rules/fdrl_01SDCCSbTxrXDpWc1phhtcfK
```

The call needs an OAuth access token with the `org:admin` scope and does not accept Admin API keys.